**What `search_result` does in the Claude API**

`search_result` names a kind of content block in the Claude API. Its job is to carry text that the developer's own application retrieved, for example a paragraph from a product manual, into a request to Claude. The block supports retrieval-augmented generation (RAG), the pattern in which an application finds relevant text first and the model answers from it, and it supports RAG with citations. In the Anthropic Go SDK the block is described by `anthropic.SearchResultBlockParam`, and cited text is returned on the `Citations` field of each response `TextBlock`.